**`WebSearchResultBlock` and `WebSearchResultBlockParam` in the Claude Messages API**

`WebSearchResultBlock` is the Claude Messages API object for a web search result. Its `type` is `"web_search_result"`, it has three string fields, and its `page_age` is a string or null:

```
type: "web_search_result"
encrypted_content: string
page_age: string or null
title: string
url: string
```

The input form, `WebSearchResultBlockParam`, has the same five fields. The one difference is that `page_age` is optional there.